**Anthropic Terraform provider 0.2.0: state upgrade from 0.1.0**

Anthropic Terraform provider 0.2.0 upgrades state written by 0.1.0 by itself, so the state needs no manual action. Until the first `apply` or `apply -refresh-only` with 0.2.0, however, `terraform state show` shows nothing for a resource from 0.1.0, and `terraform show` fails. After that apply there is no way back to 0.1.0. A copy of the state file should be kept if one may be needed.